A staff engineer at a game studio hears two opposite stories about the automated reviewer: some colleagues say they fix what it flags, while others say everyone ignores it. He has started sampling pull requests to check whether flagged problems were later fixed, which is slow.

The Claude Code Review analytics dashboard, at claude.ai/analytics/code-review, has a number that speaks to this. Its **Code Review feedback** section shows the count of review comments that were auto-resolved because a developer addressed the issue. Each comment in that count is one where someone acted on what the review raised.

To learn where those fixes happen, he can look at **Repository breakdown** on the same dashboard, which lists comments resolved for each repository next to PRs reviewed and review runs.